**Batch actions: asking for a closing screenshot**

A batch action, in the computer use toolset `computer_toolset_20260801`, is a turn in which Claude issues several member tool calls at once. To have every batch end with a screenshot, state that in the system prompt. This Python SDK example uses Claude Opus 5.5 on the Claude API:

```python
response = client.messages.create(
    model="claude-opus-5-5",
    max_tokens=4096,
    system="End each group of actions with a screenshot so you can verify the result before continuing.",
    messages=messages,
    tools=[{"type": "computer_toolset_20260801"}],
)
```

Here `client` is your API client and `messages` is the conversation history.